**Google Cloud offers Claude as "Anthropic managed" or "Google managed". I assumed only the Anthropic managed one gets context editing. Correct?**

That assumption is wrong: both variants have it. Context editing, which clears old tool results or earlier thinking blocks from a conversation server-side, works with the Messages API on Claude Models on Google Cloud (Anthropic managed) and on Claude Models on Google Cloud (Google managed).

The same holds for the Claude API and for Microsoft Foundry. On each of these four, the feature is in beta, supports all models, and requires the beta header `context-management-2025-06-27`. Amazon Bedrock, Amazon Bedrock (bedrock-runtime) and Claude Platform on AWS offer it in beta as well.